**When Claude fetches nothing, or asks every time**

If Claude fetches no links at all in a Cowork task on your computer, your organization may be one where web fetch isn't available. If Claude asks before every single fetch, an admin may have required that prompt, and choosing Allow all for this website might then approve the current link alone. Both outcomes come from organization settings. Older versions of Claude Desktop and tasks running in the cloud may behave differently.